MVB Bank's AI team set up governance together with Information Security before it built its first digital worker, the bank's term for a reusable automation that handles routine manual work. Anthropic's case study on MVB Bank describes two controls. First, a person is always in the loop when AI is involved. Second, each digital worker has a confidence threshold, set through testing, and any result that falls short of it goes to a person for review.